A program reading the `stream-json` output of Claude Code always receives the `SessionStart` and `Setup` hook events, with no extra option. To see hook lifecycle events beyond those two in the same stream, it has to opt in. The opt-in is the CLI flag `--include-hook-events`, which depends on the output format being set with `--output-format stream-json`:

```bash
claude -p --output-format stream-json --verbose --include-hook-events "query"
```